The request timeout in the Anthropic Ruby SDK covers more than time spent on the network. Each `Anthropic::Client` has an HTTP connection pool, with a default size of 99. If every connection in that pool is checked out, a new Claude API request queues until a connection becomes available. The time spent queuing counts toward the request's timeout, which defaults to 10 minutes for non-streaming requests and can be set with the `timeout` option.